**Error `-32602` from an MCP server**

An Invalid params rejection, code `-32602`, can come from many kinds of malformed input, so the number alone does not identify the cause. One cause to check under Model Context Protocol (MCP) version `2026-07-28` is a request sent without `io.modelcontextprotocol/protocolVersion` or without `io.modelcontextprotocol/clientCapabilities`. Both are mandatory on each request, while `io.modelcontextprotocol/clientInfo` is one that clients should add as well. All three belong in the request's `_meta`.